Priya is a freelance analyst with a new MacBook and a current Claude Code version. She has been pasting numbers into a spreadsheet to plot them, and she would prefer that Claude draw the chart. A search for `cc-plugin-easel` on the **Built-in** tab of `/plugin` returns no match, although her machine and version both qualify.

The next thing to check is how she signed in. The charts mod `cc-plugin-easel`, a plugin built into Claude Code that gives Claude a tool for drawing charts, requires sign-in with a claude.ai subscription. If her session isn't signed in that way, this requirement is unmet.

Once she signs in with a claude.ai subscription, she can repeat the search. Other requirements still apply, including macOS or Linux outside WSL, and Claude Code v2.1.321 or later, with v2.1.326 or later for Team and Enterprise.